`stopReason()` and the tool input are the two things to inspect before Java code runs a tool that Claude requested in a stream. With the Anthropic Java SDK, a tool call's input is returned as the empty object `{}` when the input was cut off, and also when it was not valid JSON. An application that executes tools itself should make both checks on the final message built by `MessageAccumulator`, the helper that assembles stream events, and only then call the tool.